**What a refused turn does to the rest of the history**

A refused turn, meaning one that Claude answered with `stop_reason` set to `refusal`, affects everything sent after it on the Claude API. As long as the conversation holds that turn, the same model keeps refusing the later ones. Three fixes break the pattern: delete the turn from the history, rephrase it, or carry on with the model that answered the retry. Message threads have their own fix, which is to start another thread.